To avoid repeating the same clicks, a developer at a white-label survey platform has started writing a browser-automation bot that logs in to the Claude Console, registers an AWS KMS key and puts it on a workspace.

The bot isn't needed. On Claude Platform on AWS, both adding and attaching a customer-managed encryption key (CMEK) can be scripted with the endpoints listed in the IAM actions documentation. The IAM permissions for these steps are:

- adding a key: `aws-external-anthropic:RegisterKey`
- attaching a key: `aws-external-anthropic:UpdateWorkspace` or `aws-external-anthropic:CreateWorkspace`, plus `kms:DescribeKey`, `kms:Encrypt` and `kms:Decrypt` on the key

The script should pass the key's own ARN, because Anthropic rejects alias ARNs. It should also check its target workspace carefully, since attaching a key can't be undone.